**Q: We have customers and vendors on half our calls. Will Claude join those through Claude Meetings, or does it depend on our plan?**

It depends on the plan, and the defaults are opposite. On Team plans, Claude Meetings lets Claude join calls with outside guests by default, and an admin can turn that off. On Enterprise plans, Claude stays out of calls with outside guests until an admin allows it. Until that permission is given, Claude also leaves an Enterprise call if someone from outside the organization joins partway through. So a Team admin acts to restrict guest calls, while an Enterprise admin acts to permit them.